The "Pending" tab in Organization settings > Members is where an expired member invitation is sent again on Claude Team and Enterprise plans. After clicking the tab, find the person in the list and select the option to resend the invite. Email invitations on these plans expire after 21 days, so a resend is the step to take when the invitee did not accept within that window. Organization Admins are able to manage members on this settings page.